**My manager handed me a ticket that just says "turn on frontier safeguards for our Bedrock customers." I've never touched this. What's step one, and is there a catch?**

The ticket refers to Enterprise Frontier Safeguards (EFS), which lets eligible customers use supported models while their safety data sits in a bucket that your company or the customer holds. On Amazon Bedrock (bedrock-runtime), step one is the Bedrock-specific setup steps, which cover both applying and setting up. The catch is scope: support is in beta, it runs on the Messages API, and only Claude Fable 5.2, Claude Fable 5.1 and Claude Fable 5 are covered. Check which model your product calls on Bedrock before you commit to a date.